# Upgrade timeline: Claude Desktop 3P deployments from v1.24012.9 to v1.25927.0

This timeline sorts several changes for third-party (3P) deployments of Claude Desktop by date and by how much action each one required.

## 2026-07-24: v1.24012.9

Both 3P changes in this version were additions.

- The model picker gained a five-level effort selector for Claude Opus 5, with extended thinking always on for Opus 5.
- Admins gained `mcpPersistentAlwaysAllowEnabled`, a managed configuration key for disabling persistent "Always allow" approvals for MCP tools. Session-scoped approvals stayed available.

## 2026-08-04: v1.25927.0

Two changes touched key names and placement, with different consequences.

**Breaking: the nested v2 bootstrap response.** A bootstrap server delivers configuration to the app, and four fields in its nested v2 response moved.

| Field | New parent |
|---|---|
| `deploymentDisplayName` | `appearance` |
| `deploymentDisplaySubtitle` | `appearance` |
| `endUserAttribution` | `workspace` |
| `userContentRendererUrl` | `workspace` |

Operators who served the nested v2 response had to update it. The flat key names used in MDM (device management) were left as they were.

**Tolerated with a warning: a spelling correction.** The key `enduserAttribution` was corrected to `endUserAttribution`. The app went on accepting the earlier spelling and began recording a configuration warning when it appeared.

The attribution key was therefore affected twice in one release. In a flat MDM profile, only the capital U was new. In a nested v2 bootstrap response, the field also belonged under `workspace`.